**Root, issuing CA, leaf: a three-level chain and MCP tunnels**

If an organization registers its root on a tunnel while a subordinate authority signs the proxy's certificate, the result breaks the rules of MCP tunnels on Claude Platform (research preview). Intermediates are not allowed: the signer of the server certificate used in inner TLS must itself be a registered certificate authority. A certificate template that adds usage restrictions needs a look too, because an `ExtendedKeyUsage` extension without `serverAuth` is noncompliant, while omitting the extension is acceptable.